**Choosing a model for 100K tokens of output**

A response of 100K tokens, thinking and text combined, is out of reach for Claude Haiku 4.5 and Claude Opus 4.5, whose maximum output is 64K tokens. It fits within the 128K maximum of Haiku 5.5; Sonnet 4.6, 5, 5.5 and 5.6; Opus 4.6, 4.7, 4.8, 5, 5.5 and 5.6; Fable 5, 5.1 and 5.2; and Mythos 5, 5.1, 5.2 and Preview. The Claude API field that these maximums apply to is `max_tokens`.